# How to rename an RBAC Group with curl (Claude API, beta)

This procedure changes the name of an RBAC (role-based access control) Group through the Update RBAC Group endpoint in the Claude API's beta organization API. It works only for Claude Enterprise organizations, and it does not work for groups with source type `"scim"`, which are provisioned by an identity provider.

**1. Set two shell variables.** Put the API key in `ANTHROPIC_API_KEY` and the group's ID in `RBAC_GROUP_ID`.

**2. Send the request.**

```bash
curl https://api.anthropic.com/v1/organizations/rbac_groups/$RBAC_GROUP_ID \
    -H 'Content-Type: application/json' \
    -H 'anthropic-version: 2026-10-21' \
    -H "Authorization: Bearer $ANTHROPIC_API_KEY" \
    -d '{
          "name": "Engineering"
        }'
```

Each header has its own job. `Authorization: Bearer $ANTHROPIC_API_KEY` authenticates the call. `Content-Type: application/json` declares that the body is JSON. `anthropic-version` is an optional string header, set here to `2026-10-21`.

**3. Read the response.** A successful call returns HTTP 200 with a body like this one:

```json
{
  "id": "rbac_group_012rppKaSVsmTo6NqRDXQXNF",
  "created_at": "2024-10-30T23:58:27.427722Z",
  "name": "Engineering",
  "role_ids": [
    "rbac_role_016J8xVtKpDq3Wy9ZmN2hR4s"
  ],
  "source_type": "direct",
  "type": "rbac_group",
  "updated_at": "2024-10-30T23:58:27.427722Z"
}
```

**4. Confirm the result.** Check that `id` matches the value of `RBAC_GROUP_ID` and that `name` shows the text that was sent. The other five fields are `created_at`, `updated_at`, `role_ids` (an array of role IDs), `source_type` (`"direct"` for this group) and `type`, which is `"rbac_group"`.